**"Sandbox commands, with regular permissions"**

"Sandbox commands, with regular permissions" is the default sandbox mode for Bash sandboxing in Claude Code. A sandbox mode sets how often you are asked to approve sandboxed commands. In this one, Claude Code asks for approval as your permission rules and your permission mode say. Pick it when you want to keep reviewing the commands Claude runs. The label appears in the `/sandbox` panel.